Aisha is adding a "try another way" button to an internal Node tool. Clicking it should spin off a copy of the current agent conversation, and her code must record the copy's identifier.

The TypeScript Claude Agent SDK does this with a fork, a new session that begins from a copy of the original's history. She passes `resume` with the existing ID plus `forkSession: true`. The fork's ID appears as `message.session_id` on the system message whose subtype is `init`:

```typescript
import { query } from "@anthropic-ai/claude-agent-sdk";

const sessionId = "..."; // ID of the current session
let forkedId: string | undefined;

try {
  for await (const message of query({
    prompt: "Outline a different design",
    options: { resume: sessionId, forkSession: true, maxTurns: 5 }
  })) {
    if (message.type === "system" && message.subtype === "init") {
      forkedId = message.session_id;
    }
  }
} catch (error) {
  console.error(`Session ended with an error: ${error}`);
}
```

The `catch` is there because a single-shot `query()` throws after yielding an error result.